Ravi is a site reliability engineer whose team serves an internal engineering search tool. Developers want somewhat better results, finance dislikes services that charge per lookup, and Ravi's team is comfortable running servers.

Hybrid search with contextual BM25 is the matching choice. It combines semantic search over contextual embeddings with BM25 keyword search, where both use context generated for each chunk. The Claude Cookbook guide "Enhancing RAG with contextual retrieval" (September 13, 2024) recommends it for a balanced production RAG system: it gives strong performance, 93% Pass@10 on the guide's codebase dataset, without per-query costs. Pass@10 checks whether the correct chunk is among the first ten retrieved.

The price is operational. Hybrid search requires Elasticsearch infrastructure and its maintenance, so Ravi must plan to run Elasticsearch for the BM25 index alongside the vector database.